# Design review: deferring an MCP server's toolset

**Proposal.** An issue-triage agent on Claude Sonnet 5 attaches a public GitHub MCP server through the MCP connector, which makes the server's tools available to the request. The author wants to defer the server's toolset so its definitions are not loaded up front.

**Cost evidence.** Anthropic measured this setup on a 20-issue triage job, three runs each way. Deferred runs cost $0.56 and loaded runs cost $0.70, a 20% saving. Accuracy matched: each arm's three runs answered 17, 16, and 16 issues correctly.

**Reviewer comment 1: behavior changed.** Those requests had no tool search tool. With the toolset loaded, each run called the server's `issue_read` tool 3 or 4 times. With it deferred, no run called any server tool. If this agent depends on `issue_read`, check the call logs after deferring.

**Reviewer comment 2: a related result supports the cost claim.** In a separate test on the same job and model, with prompt caching on, added tools were marked `defer_loading` behind tool search. Run cost sat at $0.55 to $0.56 for every catalog from 7 to 502 tools, which was 45% below loading all definitions at 502. All runs scored 15 to 18 of 20, whether or not tool search was used.

**Reviewer comment 3: its limit.** In that catalog test the agent's two always-loaded tools took every call, and tool search never ran. It demonstrates what idle definitions cost and nothing beyond that.

**Verdict.** Approve after a test on tasks that require a server tool.